**More accurate answers without extra checking passes**

A Claude Managed Agents (beta) support, tutoring or document Q&A agent gets more accurate through changes to the agent itself. Supply the tools and documents the questions require. Add a `system` prompt instruction to review the work before sending a reply. Then set the model to work at a higher level than its default, with the caveat that Claude Fable 5.2 and Claude Mythos 5.2 should exceed `high` only when measurement shows an improvement. That level is the `effort` field, set beside the model `id`:

```
model: {"id": ..., "effort": ...}
```